At a quarry, a shift-handover summarizer runs on a self-managed Kubernetes cluster whose issuer URL resolves only inside the cluster. It needs Claude API access, and Anthropic has no route to the cluster's signing keys.

The `inline` mode of Workload Identity Federation (WIF) is meant for this case, and also for air-gapped environments or explicit control over key rotation. The operator registers the federation issuer with the public keys embedded in `jwks`:

```json
{ "type": "inline", "keys": [...] }
```

`keys` takes the array of JWK objects, meaning the `keys` array from inside the JWKS document and not the wrapper object around it.

The cost is manual upkeep. Inline keys are never refreshed automatically. Once the cluster rotates its signing keys, all token exchanges fail signature verification until the operator updates the issuer configuration with the new JWKS.